The `review-proposals` skill in Anthropic's `commercial-legal` plugin (anthropics/claude-for-legal repository) ends with two closing actions. Once every pending playbook update proposal from the playbook-monitor agent has been resolved, Claude is instructed to show a summary of what changed, and after that to archive the proposals file it was working from.